**Measuring Claude Science adoption without reading conversations**

An organization that wants to see how widely its members have taken up Claude Science, along with metrics about their sessions, can get that picture without viewing anything said in those sessions. The feature that provides it is usage analytics, which leaves conversation content out. Access to the standalone Claude Science desktop app ended December 16, 2026, with Enterprise access ending on January 8, 2027.